**Q: I'm building an agent and would love a standard way to check things as they happen, and not only tool calls. I also care about the raw LLM completions and a few workflow steps of our own. Would MCP interceptors reach those?**

That is the plan in the MCP Interceptors Working Group charter dated 2026-04-21. Interceptors, a proposed Model Context Protocol (MCP) primitive for validating or transforming context, would attach through lifecycle event hooks. The MCP operations named for these hooks are tool calls, resource reads, prompt gets, sampling, and elicitation. The hooks are also meant to be extensible to context operations that MCP doesn't define, with LLM completions and custom application-specific workflows given as examples. The proposal, SEP-1763, was a Draft on that date, so this was intended scope and not accepted specification.